An MCP server that keeps a list of allowed hosts must include the host and port of its tunnel route's internal URL, such as `docs-mcp.example.corp:8080`. Requests arriving through a Claude Enterprise MCP tunnel carry that pair in the `Host` header. When the server turns the header down, it answers 421, which the tunnel's proxy logs as `request completed` with status 421.